**Preparing an RSA or EC key for the self-hosted Agent Proxy**

RSA keys from 2048 to 4096 bits, in PKCS #1 or PKCS #8 form, work for both OAuth 2.0 client credentials and JWT bearer on Claude Code's self-hosted Agent Proxy. EC keys on P-256, P-384, or P-521, in SEC 1 or PKCS #8 form, are an additional choice for client credentials. The key must be unencrypted, and its PEM text has to become a single base64 line. Running `base64 -w0 <key-file>` on Linux or `base64 -i <key-file>` on macOS produces that line, which is the private key secret value that the proxy expects.